**`cost.list` with seven grouping dimensions (Python, Usage and Cost Analytics API)**

`client.beta.organization.analytics.cost.list` is the Anthropic Python SDK method for the cost endpoint of the Usage and Cost Analytics API, a beta Claude Platform API that reports historical usage and cost. With `time_bucket_width="1d"` it returns daily rows, and all seven dimensions below fit in one `group_by` list. Each row holds its day in `starting_at`, its dimensions in `group`, and its cost in `cost.amount`.

```python
import anthropic

client = anthropic.Anthropic()

rows = client.beta.organization.analytics.cost.list(
    starting_at="2026-09-01T00:00:00Z",
    ending_at="2026-09-08T00:00:00Z",
    time_bucket_width="1d",
    group_by=[
        "workspace_id",
        "model",
        "service_tier",
        "context_window",
        "inference_geo",
        "cost_type",
        "token_type",
    ],
    limit=1000,
)

for row in rows:
    print(row.starting_at, row.group.workspace_id, row.group.model, row.cost.amount)
```